Years ago, Marcus sent a wholesale price sheet to his bakery's entire retail list by mistake. He likes the idea of an assistant preparing emails, but he worries that it might fire one off by itself.

In the Migma plugin for Claude, nothing goes out until the user says yes. Before approving, Marcus reviews five things:

- the audience
- the recipient count
- the sender
- the subject
- the final preview

A wrong list would be visible at this stage, in the audience and the count. Once he is satisfied, he has two routes. He can send from Migma itself, or he can push the finished emails straight to Klaviyo, Mailchimp or HubSpot.